The Code Review check run was improved in the Claude Code 2.1.285 release so that it says when a repository's REVIEW.md file wasn't applied. The changelog gives two examples of when this can happen: a very large pull request, and a repository in which REVIEW.md is a symbolic link.